**Q: My company rolled out Claude for M365 through the Enterprise Admin Console, and I can't find dictation. Is my install broken?**

Missing dictation is expected in that setup. For members of a deployment managed from the Enterprise Admin Console, dictation is not available, and neither is icon search. This holds even though you sign in with a Claude account.

Two other differences apply to these members. Files that you attach are not uploaded to Anthropic. The add-in also does not send your diagnostic traces to `api.anthropic.com`, a route that it can otherwise use with a Claude account sign-in.